**Where does Anthropic's `/change-request` template record who does the work, who gets told, and who signs off?**

Three tables handle that in the change-request skill of Anthropic's Operations plugin (repository anthropics/knowledge-work-plugins). The Implementation Plan table lists step, owner, timeline and dependencies. The Communication Plan table lists audience, message, channel and timing. The Approvals Required table lists approver, role and status, and its template row shows the status as Pending:

```markdown
### Approvals Required
| Approver | Role | Status |
|---|---|---|
| [Name] | [Role] | Pending |
```

Owners of the work go in the first table, the audiences to be told go in the second, and the approvers go in the third.